**My cURL command ignores `ANTHROPIC_BASE_URL`**

*I exported both variables for my self-hosted Claude Managed Agents server. The SDK snippets from the hosted guides reach my server, but a cURL snippet I pasted doesn't. What's different?*

The cURL examples in the hosted Managed Agents guides have `https://api.anthropic.com` written into the URL. Replace that address with `$ANTHROPIC_BASE_URL` before you run one.

SDK and `ant` CLI examples pick up the address on their own, because they read it from `ANTHROPIC_BASE_URL` and the key from `ANTHROPIC_API_KEY`. They call your server when you run them in the terminal where both are set. For the quickstart stack, from the directory with `.env`:

```bash
export ANTHROPIC_BASE_URL=http://127.0.0.1:8400
export ANTHROPIC_API_KEY=$(grep '^CMA_SERVER__API_KEY=' .env | cut -d= -f2)
```

Don't run Claude Code or `docker compose` in that terminal, since they read the same variables.